`server_tool_use` and `web_search_tool_result` are the two back-to-back content blocks that make up a web search in a Claude Messages API stream. The first, named `web_search`, is the call, and the second holds the results. In Anthropic's example on Claude Opus 5.6, the call block opened as:

```json
{"type":"server_tool_use","id":"srvtoolu_014hJH82Qum7Td6UV8gDXThB","name":"web_search","input":{}}
```

The result block that followed it repeated that `id` as `"tool_use_id":"srvtoolu_014hJH82Qum7Td6UV8gDXThB"`.